Claude's memory tool is a stable Claude API feature for Claude 4 and later models that prevents knowledge from being lost when a conversation ends. Claude writes information into memory files, which persist between sessions, and retrieves it in later conversations. Knowledge therefore accumulates over time, and it does not all have to occupy the context window. The tool is client-side, so the files are held in storage that the developer's application controls.